`auth.denied` and `access.denied` are Claude apps gateway audit events that record the reason and the client IP, since no user identity exists at those denials. `auth.denied` adds the request path. Two `access.denied` reasons change the contents:

* `xff_unparseable` adds the `X-Forwarded-For` entry that couldn't be read.
* `client_ip_unknown` omits the client IP, because the connection had no peer address while an `access_control` list was set.